**Extending attributed view to recipients of a Claude smart report**

Giving report recipients the attributed view involves two settings in a Claude Enterprise organization. The first applies to the whole organization: "Allow attribution to individual users," which starts off and decides whether member names can be revealed in smart reports at all. Until it is on, the second setting can't be used. The second is chosen per report, during creation or from the sharing steps, and it is optional. Its label is "Allow attributed view for people you share with."